**What has to be true for the `code` settings in my Claude apps gateway policy to take effect in Claude Desktop's Code tab?**

The `code` key holds a policy's Claude Code settings. Apart from some provider and model variables, those settings apply in the Code tab when all four of these conditions are met:

1. The same policy has a `desktop` key. An empty `desktop: {}` is sufficient.
2. Claude Desktop is at version 2.9939.2 or later.
3. The Claude Code managed settings on the machine running the session name this gateway. For an SSH session, that machine is the remote host.
4. That machine connects to the gateway over HTTPS on a private network.

One exception remains even then: if a proxy in front of the gateway answers `/managed/settings` with its own 404, the Code tab starts without the `code` settings.